Per-message effort is the Claude API form of the effort setting that changes effort between user turns while keeping the cached prefix. It may not combine with the setting that turns thinking off, or with the one that turns off up-front thinking. A developer who plans to use per-message effort together with either setting checks the per-message effort restrictions first to learn which combinations are allowed.